An all-time presync journal on Tres Finance is requested by leaving `timestamp_Gte` and `timestamp_Lte` out of the export call; including them limits the export to a date range. The remaining arguments stay the same either way, among them `excludeSpam: true`, `onlyReady: true`, `applyFilterToChildren: true` and `ignoreFee: false`. The all-time form looks like this:

```graphql
query {
  transaction(
    limit: 20
    offset: 0
    currency: "usd"
    exportName: "pre_sync_journal_<date_range>"
    exportFormat: "PRE_SYNC_JOURNAL"
    outputFormat: XLSX
    excludeSpam: true
    onlyReady: true
    applyFilterToChildren: true
    ignoreFee: false
  ) {
    __typename
  }
}
```

This GraphQL `transaction` query is how the TRES Finance plugin's `tres-erp-rule-suggestions` skill has Claude trigger the spreadsheet.